Being an administrator doesn't pass administrator access on to the agent runs that you schedule on self-hosted Claude Managed Agents. When you create a scheduled deployment (an agent run at set times) while signed in as yourself, its runs act as you but are limited to the default access of the `user` role. Runs have an administrator's access when the deployment was created with the server API key, and those runs carry on even after that key is replaced. What decides the outcome is the credential used at creation.